`disableAutoUpdates`, when set to `true`, does more than turn off automatic updates in Claude Desktop 19.28495.1 or later. In those versions, Claude Desktop on third-party (3P) also doesn't turn to `downloads.claude.ai` for a component that the offline installer includes. The components built into the offline installer are the VM workspace bundle and the Claude CLI binary.